**Q: Java and PHP are both camelCase, so the EFS workspace fields should be spelled the same in each SDK. Am I missing something?**

Only half of them match. For creating a customer-linked Enterprise Frontier Safeguards (EFS) workspace with the Admin API on Claude Platform, the Java and PHP SDKs share the storage names but capitalize the ID fields differently:

| Purpose | Java | PHP |
| --- | --- | --- |
| Customer's user profile ID | `userProfileId` | `userProfileID` |
| Customer's key, if registered | `externalKeyId` | `externalKeyID` |
| Registered bucket | `safeguardsStorage` | `safeguardsStorage` |
| The same bucket | `transcriptsStorage` | `transcriptsStorage` |

Java ends the two ID names in `Id`, and PHP ends them in `ID`.